Clicking through the Claude Console is only one of two ways to add an AWS KMS key and attach it to a workspace on Claude Platform on AWS. An operations engineer who prefers a script can carry out these customer-managed encryption keys (CMEK) steps programmatically instead, bearing in mind that an attached key can't be removed or replaced. The endpoints to use for that are listed in Anthropic's IAM actions documentation.